**Reaching brand knowledge while working in Claude**

A user who keeps brand guidelines, assets and creative templates in Frontify may want that material at hand while working in Claude. The Claude marketplace on claude.com lists a plugin for this purpose. According to its listing, the stored brand knowledge becomes available wherever the user is working in Claude. The plugin that provides this access carries the same name as the place where the material is kept: Frontify.